A bakery owner has chosen a new shift lead and wants a formal written offer in Word format, but she has not yet settled the start date or found the candidate's mailing address. The job-post-builder skill in Anthropic's Small Business plugin, from the GitHub repository anthropics/knowledge-work-plugins, covers this with a reference file named `offer-letter-template.md`. That file is the base template for the offer letter .docx file.

The template marks every variable with a bracketed field such as `[PROPOSED START DATE]` or `[CANDIDATE ADDRESS LINE 1]`. Each one is either replaced with an actual value or left as a placeholder for the user to fill in. Any placeholder that remains must be marked clearly, so it is obvious what still needs to be completed before sending. The baker's draft can therefore carry the title and pay now, with the date and address flagged as unfinished.